**Postmortem (illustrative): the upgrade that seemed to lose**

*What happened.* A team with a ticket-reply feature on the Claude API compared its current model (the incumbent) with a newer one (the successor). The eval scored each reply by similarity to a stored reference. The successor scored lower, and the team nearly cancelled the migration.

*Cause.* Nobody had recorded who wrote the references. They turned out to be saved outputs of the incumbent. Reference-match scoring against model-written text pays for imitating that model and does not measure correctness. A migration is the worst setting for this flaw: the incumbent looks best by construction, and the successor loses points for each difference in style.

*Rule that was broken.* When the question is model A versus model B, A's outputs must never be the gold answers.

*Contributing factor.* The references had not been checked for correctness either. Incorrect labels cap the accuracy an eval can show, for reasons unconnected to the model under test. Switching to a public dataset would not have removed the risk, since widely used benchmarks routinely contain meaningful label error.

*Actions.*

1. Tag the ground truth with its origin: human-written, human-verified, or a model's outputs together with the name of that model.
2. For model-derived references, prefer a rubric or a pairwise judge (a grader that compares two outputs directly) over reference similarity. The alternative is to have a person verify a sample of the references before using them.
3. Draw ten cases and work out their expected answers independently, then compare the results with the stored labels.
4. Rerun the comparison after these changes, and discard the original numbers.